After Claude reorders a set of search results, the calling code needs a reply it can parse into an ordered list. Claude Academy's Vertex AI course handles this by ending its re-ranking prompt with a required JSON shape:

```json
{"document_ids": str[]}
```

The prompt states that the array should contain k document ids, k being how many documents Claude was asked to select, and that relevance should decrease from the first element to the last. The field carrying that ranking is named `document_ids`.